# Code review: a Python summary of Compliance API settings

The function under review takes the parsed JSON body of the Claude Compliance API call `GET /v1/compliance/organizations/{organization_id}/settings`.

```python
def summarize(body):
    v = {e["name"]: e.get("value") for e in body["settings"]}
    return {
        "managed_version": v.get("claude_code_managed_settings_version") or 0,
        "instructions_text": v.get("organization_instructions_configured"),
        "default_env": str(v.get("claude_code_default_worker_environment_id")),
        "attribution": v.get("smart_reports_attribution_enabled", False),
        "org_skill_sharing": v.get("org_wide_skill_sharing_enabled"),
    }
```

**`managed_version`.** Entries in `settings` are typed. Integer entries hold a number or null, and null means no limit or value is in force, so turning it into 0 invents a version. The setting itself is only the version number of the Claude Code managed settings ("Managed settings"); their contents are not returned.

**`instructions_text`.** The key name misleads. `organization_instructions_configured` ("Organization instructions") is a Boolean saying whether the organization has saved instructions for Claude that apply to every member. The text never appears in the response.

**`default_env`.** This String entry is the ID of the default environment for Claude Code cloud sessions. Null means nothing is configured, and `str()` would turn it into "None".

**`attribution`.** `smart_reports_attribution_enabled` says whether Smart Reports, which show how the organization uses Claude, can show which member ran a session. It can be omitted when the API key was not created in the requested organization, and absence does not mean off, so drop the `False` default. A name can appear in a report even when it is false, and it can be true while `smart_reports_enabled` is false because it also covers earlier reports.

**`org_skill_sharing`.** Prefer `claude_ai_skill_publish_policy` whenever the response has it. Sharing skills and plugins with specific people is a different setting, `skill_sharing_enabled`, which this summary omits.